**Questions and Answers for Teams Evaluating the Lusha Plugin for Claude**

*What does setup involve?*
A single sign-in is required, and there is no API key to supply. The Lusha plugin, listed in the Claude marketplace for finding and enriching B2B contacts and companies, works with all Lusha plans, and that includes Free.

*When are credits spent?*
Lusha credits are used when a contact is revealed. The user sees what each reveal costs before spending a credit.

*Will it contact prospects on my behalf?*
It will not. Lusha neither sends messages nor adds people to sequences.

*How large is the database?*
By its own description in the listing, Lusha is a business contacts database and sales intelligence platform holding 515M+ verified contacts and 29M+ companies. It also reports 26 dated buying signal types, which are events such as funding rounds that help users time outreach.

*Which audits and certifications does Lusha report?*
The listing states that Lusha is independently audited for SOC 2 Type II and for three ISO standards: ISO 27001, ISO 27701 and ISO 42001. It further describes Lusha as GDPR certified and CCPA validated.

*Who is it meant for, and which products does it compare itself with?*
According to the listing, Lusha is built for sales, marketing, RevOps and recruiting. Lusha names six products to which it considers itself a modern alternative: Apollo, ZoomInfo, Clay, RocketReach, Clearbit and Cognism.